**How to run a settings review in the Claude Enterprise security center**

These steps are for an organization on Claude Enterprise that wants to check its Claude settings against the configuration Anthropic recommends. The tool for this is the security center, a page in Organization settings.

1. **Confirm that you can get in.** Owners and the Primary Owner can open the security center. Other users can open it if their custom role includes Security posture access through role-based access control (RBAC). Some organizations, including HIPAA-ready ones, can't give Security posture access through custom roles.

2. **Open the page.** In Claude, open your account menu, choose "Organization settings," and then select "Security posture."

3. **Start with what is new.** Markers appear on controls (the settings being checked) that were recently added or whose value recently changed. Trends over time show how your organization's results have moved.

4. **Read each control.** You see the value currently set, the recommended value when one exists, whether the control passed, and where the setting is changed. Some controls have no recommended value to compare against.

5. **Make changes elsewhere.** The security center is view-only and never alters a setting. To fix something, go to that setting's own page in Organization settings and change it there.

Opening the page and reading through the controls leaves the organization's configuration exactly as it was, so a review can be done before anyone decides what to change.